An open-source maintainer is asked to fix a small bug in a repository she has never cloned. Her laptop is already busy with another project, and she would prefer not to set up a second codebase for one change.

Claude Code's Cloud execution environment fits this. An execution environment is the machine where Claude edits files and runs commands, and in the Cloud environment that machine is not hers: code runs on Anthropic-managed VMs, or on self-hosted environments that her organization operates. Cloud is meant for two situations, and she is in both: offloading tasks, and working on repositories that aren't on the local machine. It differs from Local, the default, where everything runs on her own computer, and from SSH, where code runs on a remote machine she logs in to herself.